`baa_confirmation_required` is a result that the Claude Platform Admin API can return for a request to create an Enterprise Frontier Safeguards (EFS) workspace linked to a customer. When it comes back, the workspace should be created in the Claude Console instead. There, **Create workspace** on the Workspaces page offers the selections needed: **Use this workspace exclusively for one of your customers**, **Enterprise Frontier Safeguards**, the customer's bucket for both storage settings, and any key.